# Where an MCP tunnel keeps its certificate authority

Repairs to a Claude Enterprise MCP tunnel are easier to reason about once you know which storage may contain the tunnel's certificate authority (CA). The location depends on the deployment tool. Helm and Argo CD installs have a Secret named `mcp-tunnel`, and Docker Compose installs have a directory named `data/`.

Either location can hold a CA that is already on the tunnel, and setup keeps that CA when it runs again. For this reason neither should be deleted before a rerun. On Helm, removing the release is a separate matter from removing the Secret, because this command leaves the Secret behind:

```bash
helm uninstall mcp-tunnel -n mcp-tunnel
```

Among the rerun cases, that uninstall is meant only for a failed first install.

On Docker Compose, the setup component writes two things into `data/`: its CA and the proxy's server certificate. A CA already in the directory is retained. The run's log ends with `init completed successfully`.

Losing all of `data/` leads to one of two recoveries. With a current backup, you restore the directory under the same owner and mode, update the server certificate because the restored one can be expired, and create both containers again. Lacking a current backup, you rebuild the directory.

One certificate option takes setup out of the picture. When you supply your own server certificate, setup doesn't run at all, and deployments made with `kubectl apply` are required to use that option.

Research preview tunnels follow these repair procedures only on release 3.0.0 or later.